The effort setting on Claude Opus 5.5, which trades cost for intelligence on the Claude Platform, governed how much work the model did next to Claude Sonnet 5.5 at its default, `high`. On Anthropic's 478-problem SWE-bench Pro subset, Opus 5.5 at `low` produced a little over half of Sonnet 5.5's output tokens and a little over a third of its cache reads (prompt tokens served from the cache). At its own default, `medium`, Opus 5.5 did slightly more work per task than Sonnet 5.5 and solved about 5 percentage points more, for about twice the cost.